**Textbook passage: where a setting lives in Claude Managed Agents**

Changing the behavior of a Claude Managed Agents application begins with finding the object that holds the setting. With the Python SDK, the model, system prompt and tools belong to the agent:

```python
agent = client.beta.agents.create(
    name="Coding Assistant",
    model="claude-opus-5-6",
    tools=[
        {
            "type": "agent_toolset_20260401",
            "default_config": {"enabled": True, "permission_policy": {"type": "auto"}},
            "configs": [
                {"name": "web_fetch", "enabled": False},
                {"name": "web_search", "enabled": False},
            ],
        },
    ],
)
```

This minimal call supplies three arguments, `name`, `model` and `tools`. The object it returns can be reused across sessions and is versioned, with `agent.id` and `agent.version` identifying it.

Web access is one of these agent-level choices. The `configs` list above disables `web_fetch` and `web_search` and leaves the rest of the toolset enabled. Either one is switched to `enabled: True` only for a job whose description calls for the web; a general-purpose agent keeps both off.

How long a change should last decides where it is made. A lasting change is an update to the agent, and creating or updating agents and environments is called the control plane. The recommended owner of that plane is the `ant` CLI. Application code owns the data plane, meaning it runs sessions with an agent ID that it has stored.

A change meant for a single run is made at session creation instead. The `agent` parameter of `client.beta.sessions.create` has an `agent_with_overrides` form that replaces `model`, `system` or `tools`, and the replacement applies to that session alone.